**My understanding is that Claude Code lives in the terminal and I can keep my current IDE and Git setup. Correct?**

Correct. Claude Code runs in your terminal and works alongside your preferred IDE and development tools, and Anthropic says it does not require you to change your workflow. It can also use your tools to extend its own capabilities. Anthropic names two kinds: command line tools, with Git as the example, and MCP servers, which are tool connections such as the one for GitHub. So your editor stays the same, and Claude Code can itself use tools like Git while it works.